`data` is the array of results returned by List Session Threads in the Claude API's beta Managed Agents API on Amazon Bedrock, the endpoint at `GET /anthropic/v1/sessions/{session_id}/threads`. Each element is a `BetaManagedAgentsBedrockSessionThread` object describing one thread in the session. The array has a defined order: the primary thread comes first, and the child threads follow in spawn order, which is the order in which they were spawned.